**Q: I'm the frontend person on our team. The backend now gets citation data back from the Claude API. What can I actually build with it?**

Because the Claude API's citations feature returns structured data, including each citation's `cited_text` and `document_title`, you have several interface options. You can show users exactly where a piece of information comes from, link straight to the source document, or highlight the cited text in its context.

Another option resembles an academic paper. The Claude Cookbook's Citations notebook includes a Python function that takes Claude's response object and produces text with numbered markers, such as "The answer [1] includes this fact [2]", followed by a numbered reference list that gives each cited text and its source document.